A journalist writing about money laundering wants two things for her story: how much financial crime actually gets caught, and how many automated helpers one investigator could realistically oversee.

Both figures appear in Anthropic's October 30, 2025 article "Building AI agents for financial services". It stated that financial institutions caught only about 2% of global financial crime. It also cited McKinsey's finding that a single team member can effectively supervise more than 20 AI agents in financial crime-detection workflows. AI agents are autonomous systems that need little intervention, and the article says they excel at spotting patterns that may slip past human analysts because of sheer volume, monitoring millions of transactions in real time around the clock. She should attribute the 2% figure to Anthropic's article and the supervision figure to McKinsey.